A hobbyist building a Windows video app for her remote book club wants the participants' copies of the app to pass small custom messages to each other, and she would like working code to start from. The Zoom plugin for Claude, found under `partner-built/zoom-plugin` in Anthropic's knowledge-work-plugins GitHub repository, has an example page for this. It is titled "Command Channel", sits at `skills/video-sdk/windows/examples/command-channel.md` inside the plugin, and gives complete working C++ code for custom command messaging between participants with the Zoom Video SDK for Windows. The code consists of a `CommandHandler` class and a delegate that uses it. For Zoom's own reference project, the page names `VSDK_CommandChannel` as the official sample, located in the zoom/videosdk-windows-rawdata-sample repository on GitHub. She can read the plugin's page first and then compare it with that sample.